PR Steward (beta) and Claude Approvals (beta) appear at the Run level of the Deploy stage in Anthropic's article "The path to an AI-native SDLC", the level at which people set limits or policies. PR Steward works on review feedback and failed CI checks. Claude Approvals uses rules and risk levels set by the team to decide who needs to approve each change and when Claude can approve it. Teams at this level also use test impact analysis to choose which tests to run on each PR.